Between `param.SetJSON` and `param.Override[T](any)`, the first is the preferred choice for rebuilding request parameters from raw JSON in the Anthropic Go SDK. `Override` is more general and makes you spell out a type parameter. `SetJSON` needs none, and it states plainly that a round trip is intended. It has shipped since SDK v1.20.0 and is imported like this:

```go
import "github.com/anthropics/anthropic-sdk-go/v2/packages/param"

// ...
param.SetJSON(b, &params)
```